**My Ruby test script finally printed an answer from Claude, yay! Before I start building my actual app, is there something I ought to study, or do I just keep going?**

Study the Messages API patterns next. That is the step the Claude Platform quickstart recommends after a first API call, because those patterns are used in every Claude integration, whatever your app turns out to be.

The Messages API is what your script already called. In the Ruby SDK, it is the `client.messages.create` request. The "Using the Messages API" guide teaches multi-turn conversations, system prompts, stop reasons and other core patterns:

https://platform.claude.com/docs/en/build-with-claude/working-with-messages

Comparing models, browsing features, reading the client SDK reference and comparing authentication methods come afterward, once you're comfortable with the basics.